# Limits on a mod's styling of the Claude Desktop app

A Claude Code mod can restyle the Desktop app's Code tab, but the app and the user keep control over several parts of the result.

**Scope.** A colors mod, whether Claude wrote it on request or a person wrote it by hand, needs Claude Code v2.1.324 or later in the Code tab. Its reach ends there: Claude Code running in a terminal retains its own colors.

**Motion preference.** An animated backdrop is an `Svg` wrapped in a `Shader` element, available from Claude Code v2.1.326 in the Code tab. Reduced motion prevents every shader from running, which leaves the `Svg` alone on screen. For that reason it is the first thing to examine when a backdrop looks frozen. Someone who has no need for reduced motion can disable it in the system settings and then set **Motion** to **System** in the Desktop app's **Settings > General**.

**The app's own cutoff.** The Desktop app stops a shader that flashes or runs too slowly. The pause that follows is not limited to the mod at fault. After one such stop, from any mod, the app starts no shader for as long as five minutes. An author avoids a repeat by keeping large changes in brightness or color under three per second, or by simplifying the slow shader. Recovery means waiting five minutes and starting a new session.

**Window color.** A mod may tint the title bar of a session opened in its own window through a color named `bg-title-bar` (Claude Desktop v19.28495.1 or later, or v19.56994.1 or later with a third-party provider). The user can overrule that tint with the **Window options** button in the title bar, selecting another color or no color.